**Q: Experienced history teacher here. My read is that Anthropic's differentiation skill doesn't assume students can source a document just because of their grade. Is that so?**

That is accurate. The social studies reference for `k12-lesson-differentiation` treats sourcing as a taught routine, not an assumed capacity. Its reasoning is that disciplinary thinking skills do not follow a strict grade-level progression, so the question is whether the routine has been explicitly taught, not which grade introduced it. Sourcing means asking who produced a document, why, and under what conditions. The skill calls it the foundational disciplinary skill and the prerequisite for both contextualization and corroboration.